**Promotional credits** is the heading under which the API credits from a Claude Max, Ultra, or Team plan are listed in the Claude Console. It sits on the Billing page at `platform.claude.com/spending/billing` and shows both the amount and the expiry date. These credits are for the Claude Platform, and claiming them leaves the plan's usage limits in Claude and in Claude Code as they were.